v0 was ready on day one when Opus 4.5 landed, according to the description of a Code with Claude fireside session with Vercel's Guillermo Rauch. The description attributes that readiness to planning, saying it happened "not by luck, but by design." The claim opens the summary of the session "Architecting for model step-changes," in which Rauch and Anthropic's Angela Jiang discussed how Vercel architects for model step-changes.